**`nextFireAt` in `CronCreate` output (Claude Agent SDK, TypeScript)**

`nextFireAt` is an optional number on `CronCreateOutput`, the result of the `CronCreate` tool that creates a scheduled job. It holds the next run time in epoch milliseconds. Jitter, the timing offset applied to a scheduled run, is already part of the value, so the number is the moment the job is set to run. The field needs TypeScript Agent SDK v0.3.299 or later and Claude Code v2.1.299 or later.

```typescript
// Excerpt of CronCreateOutput
type CronCreateOutput = {
  id: string;
  humanSchedule: string;
  recurring: boolean;
  nextFireAt?: number;
};
```